**Q: Our dashboard loads fine inside our MCP App, but it's cramped in the Claude chat. Should I add a button that calls `requestFullscreen()`?**

Plan for that call to fail: `Element.requestFullscreen()` isn't dependable in an MCP App's views or in the websites that they embed, and the same goes for a video player's full-screen button.

To get more space, show the MCP App itself in Claude's side panel or full screen. Either one gives the embedded site, the website that your view loads in an `<iframe>`, more room than the conversation offers. A view is one rendered instance of your app's UI in Claude, and your dashboard sits inside it.